Firms that need to document their use of AI under SEC rules can follow a self-guided AI-policy workflow in Claude for Financial Advisors. The same skill checks client-facing language against the SEC Marketing Rule and flags potential issues, applies user-configured criteria to highlight content that may call for extra compliance review, and helps record review activities inside a firm's existing governance and recordkeeping processes. Anthropic named this plugin skill Compliance and AI policy, and it leaves compliance determinations to human review and approval.